Before enforcing the prefix check on thinking blocks with `prefix_mismatch_behavior`, find out where your code edits `system`, `tools`, or earlier messages. The Claude API can help by flagging thinking blocks that failed the check but were passed to the model unchanged on requests where it wasn't enforced. Send the `thinking-binding-controls-2026-08-01` beta header, then log the entries in `input_transformations` whose type is `thinking_mismatch_allowed`.